**Let this project and other projects message each other** is a setting in Claude Code Projects, the public beta feature in which Claude coordinates related work as parallel threads inside one ongoing conversation. It sits under **Project settings > General**, which you open at claude.ai/code or in the desktop app. Turning it off stops messages between that project and your other projects. It also clears the **Always allow** choices the project had for messages, meaning the approvals that let two projects message each other from then on.